**Is CMEK self-serve, or does someone at Anthropic have to do something first?**

*Context: Claude Models on Google Cloud (Anthropic managed), and I know my way around Cloud KMS.*

Anthropic acts first. Customer-managed encryption keys (CMEK), which let you use your own Google Cloud KMS key, must be turned on for the Anthropic organization that setup created, and you request that from your Anthropic account representative. Once it is on, the rest is yours:

1. Open the Claude Console.
2. Follow the CMEK setup for Google Cloud KMS, using its **Claude Platform** tab for the Console steps.
3. Create the key, add it, verify it, and attach it.